A choir's volunteer webmaster inherits a script that lets an agent rebuild the sheet-music site in the background while still taking requests. The line that creates the client has empty parentheses, and the webmaster wonders what's missing.

Nothing is missing from that line. A client for async tools in Claude Managed Agents (beta, header `managed-agents-2026-04-01`), which let a slow custom tool run while the client keeps messaging the agent, begins like this in Python:

```python
from anthropic import Anthropic

client = Anthropic()
```

No arguments are passed. The setup happens beforehand and has three parts. The latest version of the SDK has to be installed. A credential that the SDK can find has to be available, and a CLI sign-in is one example. An agent environment also has to exist. With those three in place, the webmaster can create the agent, create its session and run the script.